Two siblings run a bicycle repair shop. One has never written code but has an idea for a service-reminder app; the other once worked as a software developer. They wonder whether a single hosting product could suit them both. Vercel's listing on the Claude Marketplace says it can: Vercel is "built for everyone, from a person with an idea to a professional developer." The listing also sets out the division of labor. The user builds with Claude, and Vercel handles the rest, which it names as four things: deployment, security, governance, and global delivery. By that account, the siblings would spend their time making the app with Claude and leave getting it live, secured, governed and delivered to Vercel.